The Claude for Manufacturing plugin separates a placeholder rate from an invented rate by who supplied it. A placeholder was recorded by the plant at onboarding with a stated assumption, such as "assumed from last year's budget"; it is the plant's own best guess and the plant has seen it. A "typical Midwest shop rate" that the model reaches for, or a figure looked up anywhere, is nobody's number and is refused. Only the placeholder is allowed to price anything.